**Q: Pasting numbers into the report prompt every week is getting old. How can I feed live Claude Code metrics in automatically?**

Look at the example script `fetch-claude-metrics.sh` in the Claude Code ROI guide (`anthropics/claude-code-monitoring-guide`). It queries Prometheus with `curl -s` at `http://localhost:9090/api/v1/query?query=...`, extracts each value with `jq`, and stores it in a shell variable. The line for total cost is:

```bash
TOTAL_COST=$(curl -s "http://localhost:9090/api/v1/query?query=sum(claude_code_cost_usage_USD_total)" | jq -r '.data.result[0].value[1] // "0"')
```

The filter `.data.result[0].value[1] // "0"` takes the value of the first result and falls back to 0 when there is none. The script then inserts its variables into the JSON inside a `claude -p` prompt, which asks Claude to combine the live metrics with team velocity from the Linear MCP and generate a productivity report.